A physician describes, in a few sentences, what she wants drawn from a stack of pulmonary notes. She would like to see how her request was understood before any note is processed, in case a variable was missed or described wrongly.

The clinical-note-extract skill in Anthropic's anthropics/healthcare repository builds that pause in. Step 1 turns the request into an extraction schema, an object with one entry per variable, where each entry has a required `desc` and optional `finding` and `check` keys. Step 2 executes against that schema. Between the two, the skill instructs Claude: "Echo the schema back as a table and confirm before proceeding to Step 2." The physician sees her variables, such as `fev1_pct`, `primary_dx`, `home_oxygen` and `test_date` in the skill's example, laid out as a table, and Step 2 waits on the confirmation.